**I've selected text in Claude Docs and keep pressing Tab to get to the formatting buttons. Why do I never land on them?**

Tab from the text never reaches the formatting toolbar in Claude Docs, however many times you press it. With your text selected, press Cmd+F6 on a Mac or Ctrl+F6 on Windows to move focus there. Focus stays in the toolbar after you use a formatting button, so you can apply several formats in one visit. Screen reader users should take the same route. If the screen reader's own cursor arrives at the toolbar some other way, certain buttons, "Comment" and "Link" among them, ask you to press the shortcut first.